The facilitator of a Model Context Protocol (MCP) Working Group believes her group's topic belongs among the next specification's priorities. She has been raising it whenever she catches a maintainer online and wants to know when input actually shapes the plan.

SEP-3398, the MCP process proposal accepted on 2026-10-14, sets two milestones that concern her. Planning begins 8 months before release, and that is when a roadmap is proposed and feedback from maintainers and Working Groups is gathered. Core Maintainer review opens 6 months before release, at which point priorities are published and scheduled reviews of proposals (SEPs) begin. Her group should therefore deliver its feedback during the two months between those milestones and look for the published priorities at the 6-month mark. The published release calendar supplies the exact dates.